**A flag, a value or a command: triggering setup with your own CA**

Each deployment tool triggers setup differently when a Claude Enterprise MCP tunnel uses a certificate authority (CA) that you supply. Docker Compose does it without a token, through `docker compose run --rm -T setup` on the first host, except when a new setup token was obtained. Argo CD needs a full sync between turning `setup.skip` to `false` and returning it to `true`. Helm, when neither a first install nor an upgrade failed, takes a flag following `-f values.yaml` as the change is applied: `--set setup.force=true`. On research preview tunnels, this works from release 3.0.0.